A solo attorney spends Monday morning on a software vendor's master agreement for one client and the afternoon on a renewal for a different client. She wants the details of the first engagement to stay out of the second. The `matter-workspace` skill in the commercial-legal (Commercial Counsel) plugin, part of Anthropic's claude-for-legal GitHub repository, exists for this. It manages matter workspaces, and each workspace keeps one client's or engagement's context separate from every other. The skill describes itself as a thin file-management layer: it creates, lists, switches and archives folders of matter files. Its intended users are multi-client practitioners in private practice, whether solo, at a small firm or at a large firm, because context from one matter must not leak into another.